A school's IT developer pre-approved every tool on his in-process `records` MCP server with one wildcard in the TypeScript Agent SDK. He wants deletions confirmed without giving up the wildcard.

Setting `permission_policy: "always_ask"` in the server's `tools` policy list does this. Each call Claude makes to that tool needs approval even if an `allowedTools` entry or allow rule covers it, and goes to the `canUseTool` callback or `permissionPromptToolName` tool.

```typescript
mcpServers: {
  records: {
    ...records,
    tools: [{ name: "delete_record", permission_policy: "always_ask" as const }]
  }
},
allowedTools: ["mcp__records__*"]
```

Some calls are decided earlier. A mod in a plugin he loads can approve the call. In `dontAsk` mode the call is denied unless a mod approved it. The `auto`, `plan` and `bypassPermissions` modes can approve it before it reaches the callback. The list requires Agent SDK v0.3.301 and Claude Code v2.1.301 or later.